**I rotated the signing secret on an organization webhook endpoint. Did that also put its name and description under our own encryption key?**

Replacing the secret covers the secret. For organization webhooks (beta, Claude API), when your default workspace uses a customer-managed encryption key, different requests encrypt different values:

- The signing secret is encrypted with your key when you create the endpoint or replace the secret.
- `name` and `description` are encrypted with your key when you create the endpoint or send any update to it.

So after `POST /v1/organizations/webhooks/{webhook_endpoint_id}/regenerate_signing_secret`, an older endpoint still needs an update through `POST /v1/organizations/webhooks/{webhook_endpoint_id}` for the two text fields. The update doesn't have to change those fields, since any update triggers it. Creating an endpoint handles all three values at once.